**My Claude turn got cut off, and the MCP auth token expired in the meantime. Can the follow-up request carry a fresh one and a bigger `max_tokens`?**

Both changes are allowed. In the Resumable Messages beta (header `resumption-2026-10-08`), the resuming request continues a stopped turn with appended blocks and a resumption token. Beyond those, only these can differ:

- `max_tokens`, `stream`, `server_timeout_minutes`, `service_tier` and `thread`
- `cache_control`, except the top-level value on a thread continue request
- the `thinking.block_binding` setting
- the authorization tokens in `mcp_servers`

All other fields, the beta headers, the user profile and the complete blocks must stay as they were. The exceptions are the latest `container` ID and the changes documented for Resumable Messages with other features and for refusals and fallback.